# Design note: an inventory job for service account memberships

**Goal.** An internal job records, for each service account ID that it is given, the workspaces in which that account is a member.

**Endpoint.** The job calls List Workspaces For Service Account, found among the beta organization endpoints of the Claude API: `GET /v1/organizations/service_accounts/{service_account_id}/workspaces`. The endpoint starts from one account and returns its workspaces, so the job handles accounts one at a time, authenticating with an `org:admin` OAuth access token.

**Request construction.** The URL has a single path parameter, the string `service_account_id`. Two optional headers are accepted, `anthropic-version` and `anthropic-beta`, and the job's HTTP wrapper lets callers set either one.

**Decision 1: page size is not treated as a strict ceiling.** The `limit` query parameter sets results per page, but a request with `limit=1` may get as many as 2 entries on the first page. One is the implicit default-workspace entry, which appears when the account has no explicit membership in the default workspace, and the other is one explicit membership. The extra entry exists so that a pagination cursor can be derived. Pagination tests that use `limit=1` accept either count on the first page.

**Decision 2: cursors are not stored between runs.** A cursor is the `next_page` value that the job sends back as `page`. It depends on the state of the organization, and it stops matching once the membership is removed, the workspace is deleted, or the service account is archived. Any of these can happen between two runs, so every run begins on the first page. If a cursor goes stale during a run and the API answers with a 400 invalid-request error, the job drops its partial results for that account and starts its pagination over.